Many products send the browser back to an authentication vendor's domain after sign-in, and they can't edit that vendor's DNS records. This doesn't block publication of a Sign in with Claude app, currently in beta. A redirect URI registered before publishing may sit on another domain, because the **Prove your domain** step in the Claude Console asks you to prove only the homepage's domain.